**Q: My understanding is that Omni's Slack channel for prototypes is a sandbox just for non-engineers. Have I got that right?**

No, it includes engineers as well. According to "The Claude Code guide for startups" (August 20, 2026), Omni has a dedicated Slack channel for Claude-generated prototypes, with contributions from everyone, including senior technical staff. The guide adds that Omni practices the corollary of "everyone ships," which is "everyone talks with customers." Chris Merrick, Omni's co-founder and CTO, said that even though engineers don't naturally gravitate toward customer calls, Omni deliberately puts them in front of customers because doing so closes the feedback loop faster.